**ActiveCampaign connector: from review to revision**

The ActiveCampaign connector for Claude supports a two-step way of working, as its marketplace listing presents it. Users first review past campaigns and customer activity in order to plan their next move. They then build and revise the work, and the listing says this happens directly in their ActiveCampaign account.